Two engineers building an insurance-claims triage tool on `claude-fable-5-2` disagree about a test. One wants failures to halt the build. The other wants a full list of every thinking block that a history edit invalidates. Both are right, for different steps.

The Claude API setting `thinking.block_binding.prefix_mismatch_behavior` controls what happens when a thinking block fails the prefix check, for example because content before it changed. It needs the beta header `thinking-binding-controls-2026-08-01`.

First comes the step where they change something on purpose to confirm the test can fail. There they send `"drop_block"`, so the response's `input_transformations` array lists every invalid block instead of stopping at the first.

Then they remove the deliberate change and run the real sessions with `"error"` on every request. Any change their code makes in those sessions returns the 400 error and fails the build.